**Stopping Claude Code from dropping a database table**

A database administrator keeps typing reminders asking Claude Code never to drop tables, and she wants a rule that doesn't depend on a reminder. A `PreToolUse` hook, a script that Claude Code runs before a tool call executes, can block the command deterministically:

```bash
#!/bin/bash
INPUT=$(cat)

COMMAND=$(echo "$INPUT" | jq -er '.tool_input.command // ""') || { echo "Blocked: can't read hook input" >&2; exit 2; }

if echo "$COMMAND" | grep -qi "drop table"; then
  echo "Blocked: dropping tables is not allowed" >&2
  exit 2
fi

exit 0
```

Exit 2 blocks the action, and the text written to stderr becomes Claude's feedback. The script also exits 2 when jq can't read the input, so unreadable input blocks the call. If the input has no command, `// ""` turns it into an empty string, nothing matches, and the script makes no decision. The final `exit 0` leaves the call to the normal permission flow.